An engineering manager at a media company is preparing an inventory of everything that runs in her organization's Upbound Platform deployment. She wants a single place to ask, rather than assembling the picture one piece at a time.

That single place is Upbound Hub, according to the description of upbound-hub, a skill included in the Upbound plugin in the Claude marketplace. The description calls Upbound Hub the central API for an Upbound Platform deployment and says that it gives one cross-fleet view. Among the things in that view are control planes, spaces, realms, types, packages, resources and identity providers. Because upbound-hub is the skill for querying and mutating Upbound Hub, it is the part of the plugin that is relevant to her inventory, and she can get the plugin through the "Add to Claude" link on its listing.